To hide a whole tree of home directories from a sandboxed command while keeping the working directory readable, Anthropic Sandbox Runtime (srt) combines a broad deny with a narrow allow. On Linux that looks like this:

```json
{
  "filesystem": {
    "denyRead": ["/home"],
    "allowRead": ["."]
  }
}
```

The macOS equivalent denies `/Users` instead. It works because `allowRead`, which re-opens paths within denied regions, wins over `denyRead`, the list of paths blocked from reading. With no entries in `denyRead`, everything can be read.